**Q: My teammate just finished setting up the Claude Code security action on GitHub. Do I have to kick it off on my PRs, and where will I see what it found?**

There is nothing to start by hand. Once the Claude Code security review GitHub action is installed and configured, opening a new pull request triggers it automatically. It reviews the code changes in that pull request for security vulnerabilities. The results appear on the pull request itself as inline comments, which describe the concerns it identified and recommend fixes. If you want a check earlier, before the pull request exists, run the `/security-review` command in a Claude Code session instead.